**Where the rules for proposing vendor payments are kept**

A small business owner who uses Claude to work through vendor bills needs two things settled: which bills should be proposed for payment, and what approval has to come before money leaves. In Anthropic's Small Business plugin, both are covered by one document, the Payment Run reference file that belongs to the ap-processor skill. The plugin is published in the anthropics/knowledge-work-plugins repository on GitHub, where the file is named `payment_run.md`.